Biweekly office hours on Model Context Protocol (MCP) security gave way to a monthly call driven by an agenda, together with a digest, on 2026-08-26. The change was recorded with a reference to a core maintainer meeting and GitHub discussion #3316. It was part of a restructuring that turned the MCP Security Interest Group into a routing group.